Anthropic-created skills on the Claude API let Claude read and generate four kinds of file: Excel spreadsheets with formulas, PowerPoint presentations, Word documents, and fillable PDFs. They are part of Agent Skills, the folders of instructions, scripts, and resources that Claude loads when needed. Developers can also create custom Skills to extend Claude's capabilities for their specific use cases.